**Q: No video frames in my Zoom Windows SDK app, and callbacks lag. What to check?**

The Zoom plugin's Windows message loop guide ties both symptoms to message processing, meaning the loop that pulls Windows messages off the application's queue and dispatches them so SDK callbacks can run. For missing video frames, it says to check the message loop in your main application loop. For delayed callbacks, it says to make sure messages are processed frequently enough. As a point of reference, the guide's own `PeekMessage` loops drain the queue and then sleep 100 milliseconds per iteration.